RocketReach is a plugin listed in the Claude marketplace. It provides a one-click RocketReach MCP (Model Context Protocol) server integration that works with Claude Code and with Cowork. The listing describes its uses as finding people and companies, accessing verified contact details such as emails and phone numbers, and enriching accounts.